An App Attest access token is the credential Anthropic issues to a device after an iOS or macOS app installation proves it is genuine. Three limits define it. The token is scoped to the developer's workspace, it expires after 1 hour, and it permits only two Claude API operations: sending messages and counting tokens. The beta Claude for Foundation Models Swift package obtains these tokens for the app.